**The zoom-mcp skill's routing rule for meeting lifecycle work**

The `zoom-mcp` skill, part of the partner-built Zoom plugin in Anthropic's `knowledge-work-plugins` repository, gives Claude a routing instruction: "If the user needs meeting lifecycle management, route to the REST API skill." That destination is the plugin's `rest-api/SKILL.md`, which the skill also calls `zoom-rest-api`. The reason is a gap in the current Zoom MCP surface, which has no deterministic CRUD tools for meetings, meaning none to create, update, list or delete them.